Taking only the first text block of a response can miss the real answer when the Claude Messages API's advisor tool (beta header `advisor-tool-2026-03-01`) is in use. The executor model may write a short remark, consult the advisor model, and then continue the task in a later text block. Between those two pieces of text sit the call and its outcome, linked by a shared identifier such as `srvtoolu_abc123`. The call is a `server_tool_use` block with `name: "advisor"` and an `id`; the outcome is an `advisor_tool_result` that echoes it in `tool_use_id`.